Claude Science used to be a standalone desktop app. That app has closed, and Claude Science has moved into Claude, where a user turns it on instead of installing a separate program. People who worked in the old desktop app can add their earlier work to Claude through https://claude.ai/move-claude-science, and a migration FAQ covers the move.